**Saving a stored file's contents locally**

A script that wants a local copy of a file held by the Claude Files API has two similar `GET` paths to choose from, and only one delivers the contents. The shorter one, `/v1/files/{file_id}`, describes the file through its metadata and is named GetFile. The longer one delivers the file's actual contents:

```http
GET /v1/files/{file_id}/content
```

That second request is DownloadFile, the one the script should send. It requires the usual API key and `anthropic-version` header and no beta header.